Candid seals of transparency come in four levels, and Claude can filter on them through the Candid connector (beta, paid Claude plans):

- Platinum: the most comprehensive information, including impact metrics.
- Gold: detailed financials and demographics.
- Silver: program information and organizational details.
- Bronze: basic core organization information.

A prompt such as "Healthcare nonprofits in Texas with Platinum transparency seals" uses one of these levels as a filter.